**Q: I'm new to administering Claude Code. I've worked out our `modelPricing` values from the contract. How do I get them onto everyone's installation?**

Deliver them through managed settings. `modelPricing`, the setting that makes Claude Code report cost figures at your contracted rates instead of list price, can reach developers by any of four routes: server-managed settings, an MDM policy, a `managed-settings.json` file, or a policy helper. Developers need Claude Code v2.1.242 or later for the setting to work.

Plan for upkeep too. The values are terms you entered from your contract, so revise the setting whenever that contract changes.